**Q: I assumed an overloaded MCP server had to fail an in-progress tool call and let the client start over somewhere else. Is there a way to keep the work already done?**

There is. The load-shedding use case in MCP proposal SEP-2322 (Multi Round-Trip Requests, created 2026-02-03) has the busy instance send an incomplete response with its accumulated state in `requestState`, a string only the server interprets, and no `inputRequests` field:

```json
{
  "jsonrpc": "2.0",
  "id": 1,
  "result": {
    "resultType": "input_required",
    "requestState": "foo"
  }
}
```

The client retries with that `requestState` attached. Whichever instance the load balancer picks resumes the computation from the state instead of starting from scratch and eventually returns a complete response. Since the SEP records the design as accepted, confirm details against the current MCP specification.